**Unpaired browse tools in the PagerDuty connector for Claude**

The PagerDuty connector for Claude lists four tools whose names begin with `browse_` and that have no matching `manage_` tool:

- `browse_escalation_policies`
- `browse_users`
- `browse_change_events`
- `browse_activity`

These four close the tool list on the connector's Claude marketplace page. They differ from the connector's other browse tools, such as `browse_incidents`, which is listed together with `manage_incidents`.